A user who wants a first version of an email campaign, an SMS campaign or an HTML email template, and who wants to look it over before anything goes out, can have Claude write it and store it straight in their Brevo account. The review step stays with the user. This drafting workflow is what the Claude marketplace listing describes for the plugin called Brevo.